Linking comes before applying for security teams that reach Claude through a cloud provider. A Microsoft Foundry customer deploys a Claude model and afterward links the subscription. Someone on Google Cloud Agent Platform or Claude Platform on Google Cloud links a project, and a Claude Platform on AWS customer links an account. With that step done, the team can apply to Anthropic's Cyber Verification Program (CVP), which offers every one of its tiers on these four platforms.